An end-of-session script can tell which client surface a session came from, for example `ios`, `desktop_app`, or `web_claude_ai`. In Claude Code self-hosted environments (public beta, Team and Enterprise plans), the runner passes that value to the `post-session` hook starting with v2.1.229. Sessions without a recorded or recognized surface get no value at all, so a script using `set -u` needs an empty default when it reads the variable, `CLAUDE_RUNNER_CLIENT_PLATFORM`:

```bash
"${CLAUDE_RUNNER_CLIENT_PLATFORM:-}"
```